Organizations that restrict MCP servers in Claude Code with an allowlist need two steps to let Xcode's server through while `disableSideloadFlags` is on. One step is an allowlist entry: `{ "serverCommand": ["/Applications/Xcode.app/Contents/Developer/usr/bin/mcpbridge"] }` when Xcode sits in its default location, or `{ "serverName": "xcode-tools" }` when the remaining stdio servers are identified by name. That entry goes in `allowedMcpServers`. It is needed in addition to naming the server in the managed setting `allowedMcpConfigFlagServers`, which requires Claude Code v2.1.359 or later.